Letting Claude retrieve webpages and PDFs in a Messages API call takes one addition to the request, and tuning that ability happens in the same spot. Domain lists, a cap on uses (`max_uses`), a content limit (`max_content_tokens`) and `citations` are all written on one tool object placed in `tools`. That object is the `web_fetch` tool, shown here with citations enabled:

```json
{"type": "web_fetch_20250910", "name": "web_fetch", "citations": {"enabled": true}}
```